A leadership briefing, a quick pulse check on fundraising and a close look at one donation differ in scale, and Fundraise Up says one plugin serves all three. In its description, the user begins by asking an AI assistant a question and then builds on it. That plugin, which can be added to Claude from the Claude marketplace, is Fundraise Up for Organizations.